Wording a translated title, description and 13 tags to match how buyers in that language search is the stated aim of one skill in the Translate Listings for Etsy plugin, found in the Claude marketplace. The skill takes an Etsy listing and can put it into one or more languages when a seller asks for a translation. It goes by the name `translate-listing`.